Sizing Claude Code or Cowork use from commits, changed lines, and pull requests doesn't work for every organization on the Claude Enterprise Analytics API. In user activity, under `claude_code_metrics.core_metrics`, a busy developer can show `commit_count` and `lines_of_code` (added and removed lines) at zero, with `pull_request_count` below the pull requests actually made. This happens when the organization uses customer-managed encryption keys (CMEK): Anthropic then withholds certain Claude Code and Cowork details from usage analytics as a data protection. Don't rely on those fields as a measure of use in that setup.